**Q: Zoom Windows Meeting SDK, Release build: Debug Information Format goes to `None`, right? And where do I set the exe path?**

Yes, `None` is correct. The Windows Meeting SDK deployment guide in the Zoom plugin, part of Anthropic's knowledge-work-plugins repository on GitHub, tells you to set C/C++ → Debug Information Format to `None` for Release builds in Visual Studio. That instruction is given for Release builds specifically.

The executable's path is a linker setting. Open Linker → General → Output File and enter the location where you want your `.exe` to be written. Both recommendations come from the guide's version based on Zoom Windows Meeting SDK v6.7.2.26830.